**We run a bunch of workspaces on the Claude Platform. I'm assuming that once we set up our own encryption key, it switches on across the whole organization at once. Have I got that right?**

Not quite. Customer-managed encryption keys (CMEK) on the Claude Platform are attached workspace by workspace. After your Anthropic account team grants access, an admin attaches a key to each workspace, either in the Claude Console or through the Admin API. Anthropic says plainly that workspaces without a key aren't affected. If you attach an AWS KMS or Google Cloud KMS key to two workspaces, for example, the others carry on unchanged until an admin gives them a key as well.